**I'd like to print what the agent says as my Claude Managed Agents session runs. Is there a single string on the event in C#?**

The text sits one level deeper, inside content blocks. In the C# SDK's beta Managed Agents API (`client.Beta`), agent output reaches the session's event stream as a `BetaManagedAgentsAgentMessageEvent`. Its `Content` is a list of wrapped blocks, so unwrap each one with `.Value`, keep those of type `BetaManagedAgentsTextBlock`, and read `Text` from each. Here `stream` is the object returned by `client.Beta.Sessions.Events.WithRawResponse.StreamStreaming(session.ID)`:

```csharp
await foreach (var e in stream.Enumerate())
{
    switch (e.Value)
    {
        case BetaManagedAgentsAgentMessageEvent message:
            foreach (var text in message.Content.Select(b => b.Value).OfType<BetaManagedAgentsTextBlock>())
                Console.WriteLine(text.Text);
            break;
    }
}
```

The event types come from `Anthropic.Models.Beta.Sessions.Events`.